**Q: So I've filtered my totalVI differential expression results down to the significant genes, and now I want one figure showing the top ones across all my clusters. What does the Bio-Research plugin suggest?**

A scanpy dot plot. The CITE-seq totalVI reference in the scvi-tools skill of Anthropic's Bio-Research plugin takes the first 20 genes from `de_sig`, the table of significant differentially expressed genes, and plots them per Leiden cluster. It reads expression from the `totalVI_normalized` layer, which holds the normalized RNA values from the trained model:

```python
sc.pl.dotplot(
    adata,
    var_names=de_sig.index[:20].tolist(),
    groupby="leiden",
    layer="totalVI_normalized"
)
```

`de_sig.index[:20]` selects the first 20 gene names, and `groupby="leiden"` arranges the results by cluster.